Lars is tidying a Python pharmacy-hours bot. The second request merely hands back a function's output, and he doesn't expect Claude to call anything else, so he deletes the line that describes his function.

That line needs to stay. In the Claude API, the follow-up request that sends tool results must still include the tool schema, the description of the function, in the `tools` parameter. This holds even when no further tool call is expected. The conversation history contains a tool use block and a tool result block that refer to the tool, and Claude needs the schema to understand those references.

```python
client.messages.create(
    model=model,
    max_tokens=1000,
    messages=messages,
    tools=[get_current_datetime_schema]
)
```

Lars restores `tools=[get_current_datetime_schema]`, so the final request carries both the full history and the schema it refers to.